**Q: What does `GET /v1/organizations/plugin_marketplaces` return, and in what order?**

That is the Claude API's beta List Plugin Marketplaces endpoint. Plugin marketplaces are where Plugins live, and this request lists them newest first. The list spans two kinds of marketplace: the organization's own plugin marketplaces and the personal plugin marketplaces of its members.

```
GET /v1/organizations/plugin_marketplaces
```

It lists the marketplaces themselves. To list the Plugins inside them, use the separate List Plugins endpoint, `GET /v1/organizations/plugins`, which covers Plugins in both the organization's own marketplaces and members' personal ones.